**Isn't the GitHub MCP server just a dozen or so Git commands? I doubt it's enough for CI monitoring.**

You may be thinking of the Git MCP server, which offers 13 Git-specific tools. The GitHub MCP (Model Context Protocol) server is a separate and much larger one. As the Claude Cookbook's Observability Agent notebook (September 12, 2025) reported, connecting it gives an agent over 100 GitHub-specific tools. Examples seen in the notebook's runs include `mcp__github__search_repositories`, `mcp__github__get_file_contents` and `mcp__github__search_issues`.

That breadth is what turned the notebook's Python agent, built with `claude_agent_sdk`, from a local assistant into an observability system. With those tools it could monitor workflows, analyze CI/CD failures, and give actionable insights for production systems.